**Q: What does a request from an Anthropic-hosted Claude browser look like on the wire? Custom bot UA?**

It isn't a wholly custom string. In agentic browser use, where some Claude products such as Claude Duet complete tasks at a user's direction, the requests come from a real browser running on Anthropic's infrastructure. They therefore carry that browser's own User-Agent header. Anthropic adds one thing to it, the token `Claude-Agent`, which indicates that a hosted Claude agent is driving the browser. Expect a normal browser User-Agent with that token inside it. Since any client can send the same header, confirm the source IP against the Claude-Agent list at https://claude.com/.well-known/sail before treating a request as genuine.